Building a sandbox image for self-hosted Claude Managed Agents workers on Debian, Ubuntu, or another non-Alpine base means finding the terminal description that the worker's `bash` reads. Look for `d/dumb` in `/usr/share/terminfo` and in `/lib/terminfo`. If it turns up in the first, the Dockerfile says:

```dockerfile
ENV INPUTRC=/etc/inputrc TERMINFO=/usr/share/terminfo HISTFILE=/dev/null
RUN test -r /usr/share/terminfo/d/dumb
```

Whichever directory contains the file goes into the `RUN test` line and becomes the value of `TERMINFO`.